**Minimal curl for renewing a customer's Claude billing token?**

For a `billing:attribution` connection in Claude Platform OAuth (Beta Service, might not be suitable for production use):

```bash
curl -X POST https://auth.claude.com/v1/oauth/token \
  -H "Content-Type: application/x-www-form-urlencoded" \
  --data-urlencode "grant_type=refresh_token" \
  --data-urlencode "refresh_token=$REFRESH_TOKEN" \
  --data-urlencode "client_id=$CLIENT_ID" \
  --data-urlencode "client_assertion_type=urn:ietf:params:oauth:client-assertion-type:jwt-bearer" \
  --data-urlencode "client_assertion=$CLIENT_ASSERTION"
```

Leave `scope` out: a refresh of a billing connection must not send it, and doing so returns `invalid_scope`. The last three parameters are your client authentication, with a JWT from your identity provider as the assertion. Every refresh token is good for a single use. The response contains a new `refresh_token` that replaces the one you sent, so store the new value before the next refresh.